**Does contextual retrieval run when the user asks a question?**

*I assumed contextual retrieval meant Claude rewrites each search query at runtime. Is that where it sits in the RAG pipeline?*

No, it happens earlier and it acts on the chunks, not on the queries. Contextual retrieval is a pre-processing step. The order is: split your source document into chunks, ask Claude to add context to each chunk, and only then store the result in your retriever database. The purpose of the added text is to "situate" each chunk, meaning it explains where that piece belongs within the larger document. By the time a user runs a search, the work is already done, and the retriever is searching over chunks that carry their context with them.